**How do I get the Claude Tag ID for a Slack channel? I only have Slack's T… and C… IDs.**

Those two IDs are the lookup inputs. Call the `slack_channels` endpoint of the Claude Tag API, in beta for Claude Enterprise organizations, with the workspace ID as `slack_workspace_id` and the channel ID as `slack_channel_id`:

```bash
curl \
  "https://api.anthropic.com/v1/organizations/claude_tag/slack_channels?slack_workspace_id=T01ABCD2EFG&slack_channel_id=C05HJKL6MNP" \
  -H "x-api-key: $ANTHROPIC_API_KEY" \
  -H "anthropic-version: 2026-10-21" \
  -H "anthropic-beta: experimental-claude-tag-2026-10-21"
```

The channel's Claude Tag `id` appears in `data` in the response, and it is the value that you send when attaching a bundle to the channel. An empty `data` means that the channel has to be set up first.